One key-value label on a Claude Managed Agents deployment (a configured instance of an agent) can be added, changed or removed without resending the others. Give the key a string to upsert it, or give it null to delete it, as in `{"metadata": {"owner": null}}`. A deployment stores at most 16 such keys; each key may run to 64 characters and each value to 512. This patch behavior belongs to the `metadata` parameter of the Claude API's beta Update Deployment endpoint, `POST /v1/deployments/{deployment_id}`.